A shift supervisor reports a part that looks wrong, but nobody can find the drawing note or specification it violates. How does that show up on the register? In the claude-for-manufacturing plugin's quality register record, the field `requirement_cited` holds one line giving the document and locator, for example:

```yaml
requirement_cited: "4471-B-drawing.pdf, p2, datum B, true position 0.002 in max"
```

When the requirement cannot be located, that field is null and the row carries `status: blocked`.

The required `status` field has four values. `blocked` means there is no locatable requirement. `awaiting_approval` means the nonconformance report (NCR) is not yet `approved`. The other two are `open` and `closed`. The supervisor's row reads `blocked` because no document and locator can be cited.